For a customer-managed key attached to an Enterprise Frontier Safeguards workspace (beta, Claude Platform), the audit log records calls from Anthropic once the key takes effect. A customer-managed key is one you create in your own key management service and register with Anthropic. The log doesn't contain one call for each request. On a workspace that already serves traffic, the key can take up to a day to take effect after you save.